Hana owns her agency's Claude for Teams organization and wants pull request numbers next to her Claude Code usage data. Her colleague Sam administers the agency's GitHub account, and neither knows who should do what.

They need to enable contribution metrics, a public beta feature on Claude for Teams and Claude for Enterprise plans that shows pull requests and lines of code shipped with Claude Code assistance. The work is split between two roles. Sam, as GitHub admin, installs the Claude GitHub app from github.com/apps/claude on the organization's GitHub account. Hana, as Owner, goes to claude.ai/admin-settings/claude-code and enables the Claude Code analytics feature. On the same page she turns on the "GitHub analytics" toggle. She then completes the GitHub authentication flow and selects which GitHub organizations to include. Only repositories on github.com are covered.